It is Monday morning, and a solo developer has set aside the day to upgrade an SAPUI5 app from start to finish. He has a few uncommitted edits from Friday and wonders whether he can simply begin. With UI5 Modernization, a plugin on the claude.com marketplace for SAPUI5 and OpenUI5 applications, he has two requirements to meet: the project must be a UI5 project with `ui5.yaml`, and the git working directory must be clean. Friday's edits have to be dealt with first.

Once both conditions hold, he runs:

```
/modernize-ui5-app
```

This command launches the full end-to-end modernization workflow across all five phases, which upgrades the app to manifest version 2.0.0 with a minimum framework version of 1.136.0. Each phase commits separately for easy rollback.